When every raw tool result travels through the model's context, an agent pays for that data in tokens, even if several operations were grouped into one turn. A Claude Cookbook tutorial dated November 24, 2025 described this trade-off for traditional tool calling, which can sometimes batch operations that way. Keeping raw data out of the context calls for processing it in the code execution environment, using code that Claude writes to invoke the tools itself. That Claude API capability is Programmatic Tool Calling (PTC).